Retrying Delete project works differently for server errors and for 429 responses. These rules cover the Compliance API (Claude Enterprise only), projects in claude.ai's new projects experience, and results that carry no `x-should-retry: false` header. A timeout or any 5xx response is repeated with backoff. A 429 is repeated only once at least `retry-after` seconds have passed, and the client backs off if another 429 comes.